A nonprofit's volunteer-coordination agent has its task tracker declared and its OAuth credentials stored, yet its sessions connect to the tracker without logging in. The developer never told the sessions where the credentials are kept.

In Claude Managed Agents, credentials for an MCP (Model Context Protocol) server sit in a vault, a credential store that Anthropic manages. They reach a session when the vault is attached through `vault_ids` on session create:

```json
{
  "agent": "agent_abc123",
  "environment_id": "env_abc123",
  "vault_ids": ["vlt_abc123"]
}
```

Each vault credential is tied to one MCP server URL, and Anthropic matches credentials to servers by URL. Host casing, an explicit default port or a trailing slash won't break the match, but a different path, subdomain or non-default port will. If nothing matches, the connection is attempted unauthenticated. `vault_ids` is create-only, so the fix applies to new sessions.